CLAUDE.md can hold instructions for Claude in Claude Code, for example a line telling Claude to run Prettier after every file edit. Claude follows such an instruction most of the time, but sometimes it won't. A hook, which is a command that Claude Code runs at a specific lifecycle point, makes the same step happen every single time with no exceptions. For that reason, an action that must happen without fail belongs in a hook rather than in CLAUDE.md or any other prompt.